Whether a CMA session's volume survives the end of its pod's work depends on what the API says about the session. If the session has neither ended nor gone, the volume stays: only the pod is deleted, through a suspend of the Sandbox, and the claim receives an `anthropic.com/last-active` stamp. An ended or missing session loses the claim, Sandbox, pod and volume. The question is asked when the pod's `worker` container restarts or terminates after the handoff, an event that `cma-dispatcher` from anthropics/anthropic-cli watches for.